When Claude draws a chart or diagram in the conversation and nothing in it moves, the user only has to say so. Typing "make it interactive" or "let me adjust this" prompts Claude to produce a version that can be manipulated. This applies to Claude's inline visuals, which every plan can use during the beta in the Claude desktop apps and on claude.ai web. Mobile does not have them yet.